Claude Science is described by Anthropic as the workbench where specialized tools work together, and it is designed to fit what a lab has already built. Existing tools, internal APIs, ELNs (electronic lab notebooks), internal systems and bespoke pipelines connect through connectors, skills and plugins. It can read, run and build on existing Python, R and shell workflows without anything being rebuilt from scratch. Scientific tools, platforms and domain-specific open models can connect via plugins.